The session tool runner in the Claude Managed Agents Python, TypeScript and Go SDKs places two demands on the custom tools that it executes for your application. One is speed: a call is given 325 seconds, a limit that Go's `ToolTimeout` can change. The other is repeatability: when the process dies in the middle of a call, that tool is run again. A tool that creates a ticket, for example, should be written so that a second run does no harm.